**Why the Claude Code version changes in a dev container despite a version tag**

Claude Code inside a development container (dev container) can move to a newer release even when `devcontainer.json` has not been touched. Two behaviors cause this: installation picks up the latest Claude Code, and auto-update is on by default within the container. The number in the configuration controls something else. In `ghcr.io/anthropics/devcontainer-features/claude-code:1.0`, the `:1.0` suffix fixes only which install script runs, because it is the version tag of the Claude Code Dev Container Feature.